Which model should operate a theater's seating chart, where each seat is a small square on a huge display? The developer assumes that Claude Opus 4.6 must be the better clicker, yet her captures need heavy shrinking and seats get missed.

Model choice affects click precision. Among the models that use the `computer_20251124` version of the computer use tool, Claude Sonnet 4.6 is more mechanically precise at clicking than Claude Opus 4.6, and it holds up better when screenshots require heavy downscaling. Claude Opus 4.7 narrows the gap: its precision is roughly comparable to Sonnet 4.6, and its higher resolution limit means less downscaling is needed. She should therefore try Sonnet 4.6 or Opus 4.7.

All three models support computer use only through `computer_20251124`, which is in beta and needs the `computer-use-2025-11-24` beta header on every request.